Who produced the expected answers, and do these inputs still look like real traffic? Both questions need answers from the owner before an older eval set is reused for a Claude-powered app. Expected outputs may have been written by a person, verified by a person, or generated by a model whose identity should be established. Alongside those answers, `/claude-api build-eval` examines the cases, runner and grader and reports the findings. This audit comes before the decision on how much to reuse.